Two teams at a freight-rail company each run an assistant on claude-opus-5-6, one in C# and one in Go. Both fetch long yard schedules through a tool, and both are told to mark that output for prompt caching with `cache_control`.

Each uses its SDK's tool runner, the beta helper that executes Claude's tool calls, and neither runner lets code alter the outer `tool_result` block that wraps a tool's output. In C# the runner constructs that block internally with no hook, so adding `cache_control` before it is appended is not currently supported.

The Go team has another route. Its handler can set the field on the inner content block that it returns:

```go
return anthropic.BetaToolResultBlockParamContentUnion{
	OfText: &anthropic.BetaTextBlockParam{
		Text:         schedule,
		CacheControl: anthropic.NewBetaCacheControlEphemeralParam(),
	},
}, nil
```

Here `schedule` is the string that the handler fetched.